**AWS Amplify plugin for Claude: Gen 3 and Gen 2 coverage compared**

The AWS Amplify plugin, listed on the Claude marketplace at claude.com/marketplace/plugins/aws-amplify, deals with two generations of AWS Amplify, and its listing describes each one in different terms. Gen 3 is the generation named for deploying and hosting websites and web apps on AWS. Gen 2 appears in two statements: the plugin also covers existing Amplify Gen 2 projects, and it offers guided workflows for building full-stack apps with Gen 2.

| | Amplify Gen 3 | Amplify Gen 2 |
|---|---|---|
| Purpose given in the listing | Deploying and hosting websites and web apps on AWS | Existing projects, and building full-stack apps |
| Topics named | Environments, Git and pull request deploys, custom domains, logs | Authentication, data models, storage, GraphQL APIs, Lambda functions |
| Backend wording | A managed Postgres backend with sign-in and row level security | Guided workflows for the five topics above |

The two lists differ in emphasis. Most of the Gen 3 items concern getting a site running and operating it, such as deploying from Git or from a pull request, attaching a custom domain and reading logs, and the list ends with the managed Postgres backend. The Gen 2 items are components of an application. User access shows up on both sides under different names: the Gen 3 description speaks of sign-in and row level security as part of the Postgres backend, while the Gen 2 description lists authentication as one of its guided workflows.